**Q: I'm new to Claude Code and mostly build front-end apps. Some of my bugs only show up when the site is actually running. I assumed Claude Code could only look at source files. Is there anything for a live app?**

Claude Code does more than read files, and for your case the Chrome integration is the one to use. It is the best Claude Code option for debugging live web applications. Claude Code is an agentic coding tool that reads your codebase, edits files, runs commands and integrates with your development tools. Besides its Terminal, VS Code, JetBrains, Desktop and Web surfaces, it integrates with CI/CD, chat and browser workflows, and Chrome is the browser one.